Mei's media company has a React library of about 2,300 components, many of them deprecated, and publishing it to claude.ai from Claude Code fails.

Size is the likely cause. `/design-sync`, which publishes a React design system as a Design System artifact, allows at most 4,080 published files and 256 MiB in total. Each component counts for up to two files, so 2,300 components could reach 4,600. On the first sync after a move from standalone Claude Design, the moved files count too.

To fit, Mei tells Claude which components to exclude and commits the resulting change to this file:

```text
.design-sync/config.json
```

She then starts a new session and runs `/design-sync` again. A sync that stops at about 1,000 files has a different fix: that can happen before Claude Code v2.1.334, so the answer is to update.